Every Friday, a volunteer who looks after a community library's catalogue site pastes source files into a chat window, copies the suggested edits back into her editor, and opens the pull request herself. She would like the agent to work with the repository directly.

Claude Managed Agents, which is in beta under the header `managed-agents-2026-04-01`, covers this with two separate pieces. The first is a session resource of type `github_repository`, which mounts the repository into the session's sandbox so that the agent can clone and read the code. The second is a connection to the GitHub MCP server at `https://api.githubcopilot.com/mcp/`, which lets the agent make pull requests.

The two pieces are configured in different places. She declares the MCP server when she creates the agent, and she lists the repository under `resources` when she creates each session.